# How to connect Claude Desktop on 3P to Claude Platform on AWS with an AWS profile

Claude Platform on AWS is the Claude API, operated by Anthropic and billed through your AWS account. Claude Desktop on 3P (the desktop app set up for third-party inference) can reach it with a named AWS profile, which suits teams whose developers already use the AWS CLI. Each device needs Claude Desktop 19.9903.0 or later.

1. Prepare a named profile on every device.
2. Give the profile's role the same permissions as the policy for AWS sign-in: `aws-external-anthropic:CreateInference` and `aws-external-anthropic:CountTokens` on your workspace ARN, `sts:TagGetWebIdentityToken`, and `sts:GetWebIdentityToken` under that policy's conditions.
3. Open **Developer > Configure Third-Party Inference…**. In **Connection**, choose **Claude Platform on AWS** as the **Inference provider** and **Cloud vendor profile** as the **Credential kind**.
4. Fill in these fields:

| Field | Required | Configuration key |
| - | - | - |
| **Workspace region**, such as `us-west-2` | Yes | `inferenceAnthropicAwsRegion` |
| **Workspace ID**, starting with `wrkspc_` | Yes | `inferenceAnthropicAwsWorkspaceId` |
| **AWS profile name** | Yes | `inferenceBedrockProfile` |
| **AWS config directory** | No | `inferenceBedrockAwsDir` |
| **AWS CLI path** | No | `inferenceBedrockAwsCliPath` |

The two workspace fields are required for every authentication method, not only profiles. Set the config directory when the AWS config and credentials files are somewhere other than `~/.aws`. The CLI path is the absolute path of the `aws` executable.

5. Add at least one model under **Models**, for example `claude-sonnet-5-5`. With a profile, you list the models yourself.
6. Click **Test connection**. Once it passes, click **Apply Changes**, then **Save & Restart**.

For the rest of the fleet, reopen the configuration window, click **Export**, and deploy the exported file with MDM.